**Q: My understanding is that the social-content-engine skill has Claude actually look at each Canva design before showing it to me. Is that correct?**

Yes. After a Canva autofill job succeeds, this skill in Anthropic's small-business plugin tells Claude to export each design to a permanent PNG via `POST /exports`, or the `export-design` MCP tool. Claude is then to look at each PNG and confirm that it contains real assets, not Canva's default landscape, gray rectangles or lorem-ipsum text. Designs are presented to the owner only after this visual verification passes.

The skill's gotchas file gives the reason: a job can report `status: success` and still render default placeholder graphics, and looking at the rendered output is the only way to know.